**`invalid_grant` gives no reason**

An `invalid_grant` response to a customer token refresh in Linked billing (Claude Platform OAuth, beta) tells you to stop refreshing that customer, without saying why. It usually has one of three causes:

1. The customer's organization is suspended.
2. Something on your side, such as an archived workspace, made every customer's refresh fail at the same time.
3. The token expired or was already used, the connection ended, or its workspace was archived.

Check the first two before linking anyone again. The third calls for linking the customer again.